After an M&A deal closes, the integration work can be tracked in a workplan phased at Day 1/30/90/180, with required consents followed against the deadlines in the purchase agreement, contracts assigned at scale from a repository or a manually supplied list, and status reported weekly. Anthropic's Corporate Counsel Plugin groups these four functions in one M&A module command:

```
/corporate-legal:integration-management
```